**Fields of the `platform_memory_version_redacted` activity**

`platform_memory_version_redacted`, returned by the Claude Compliance API at `GET /v1/compliance/activities` when a historical agent memory version is redacted, has three required IDs. `memory_id` is the tagged ID of the memory that the version belongs to, `memory_store_id` identifies the memory store, and `memory_version_id` is the tagged ID of the version. `workspace_id` is optional. By contrast, the `platform_memory_updated` activity treats `memory_version_id` as optional.

```json
{
  "type": "platform_memory_version_redacted",
  "memory_id": "mem_01HX...",
  "memory_store_id": "memstore_01HX...",
  "memory_version_id": "memver_01HX..."
}
```